`usage.cache_read_input_tokens` in a Claude API response counts the tokens served from the prompt cache. When it stays at zero across repeated requests whose prefixes are supposed to be identical, a silent invalidator is at work: something changes the prompt's bytes without raising an error. Because prompt caching is an exact prefix match, diffing the rendered prompt bytes of two requests reveals the culprit.